**Project-level CLAUDE.md**

The project-level CLAUDE.md is the Claude Code memory file that lives in the root directory of a project and is shared with the team. It is a Markdown file that Claude Code reads automatically when a session starts. You can commit it to version control, and you should, so that your teammates benefit from what it says about the project.